**I'm pretty new to all this. I came back to a long session in Claude Desktop's Code tab and saw something about "a summary written while you were away." Does that mean my conversation got summarized while I was gone?**

Yes. That notice comes from idle compaction, which summarizes conversations of 200K tokens or more that have been left idle for about an hour. When it has done so in Claude Desktop's Code tab or in the VS Code extension, you see a notice that says "a summary written while you were away." If the prompt cache expired during your break, the next message you send carries that summary instead of the whole conversation.